For a meetup talk about her crossword-hint agent, a developer is making a slide that lists each platform piece she used, with a column for HIPAA status. She plans to look the pieces up one by one, beginning with the background job that cleans up the agent's notes.

A single answer fills the whole column. Claude Managed Agents is not eligible for HIPAA, and that status applies to all of its sub-features. The cleanup job is one of them: it is a dream, the research preview feature on the Claude API that rebuilds a memory store from the existing store and past session transcripts. Dreams therefore get "Not eligible" like everything else.

The endpoints to which this data handling status applies are:

* `/v1/agents`
* `/v1/sessions`
* `/v1/environments`